**Why an old Claude Code session may no longer resume**

Suppose you saved a session ID two months ago, and `claude --resume <session-id>` now answers `No conversation found with session ID`. The ID may be correct while the transcript itself has been deleted. Claude Code doesn't keep transcripts forever: it clears them according to its retention sweep rules once they pass a time limit, which defaults to 30 days. That limit is called the retention period.